LawVu's Claude marketplace listing makes two statements about access control. First, Claude's access to LawVu is scoped to each user's own permissions and record access in LawVu. Second, the access provides a full audit trail. LawVu is a platform for in-house corporate legal teams that holds matters, contracts, spend, intake, documents and a knowledge base.